Before shipping an auction house's lot-description generator, a backend developer asks whether the hundreds of workers each batch spawns will pile up unless a scheduled job removes them.

No such job is needed. The product uses dynamic workflows in Claude Managed Agents (beta), where a workflow run does its work in session threads that the server creates and also archives. Every run thread is archived by the end of its run at the latest, and the server can do it sooner, once the thread returns its result or the run finishes with it. Archived threads show status `terminated`.

A scheduled sweep would mostly collect errors. While the run is open, a request to archive one of its threads is rejected with a 400 whose `error.details.error_code` is `"workflow_run_open"`. The exception is a thread the server has already archived.